A portfolio manager flipping through write-ups of many related trials wants to tell from the first line which drug, company and stage each covers, and wants to know how long each read will be. The Clinical Trial Forecast skill in the anthropics/life-sciences GitHub repository fixes both in its `trial_checklist_condense` prompt, which has Claude condense one trial's item-level analysis. The longer output, the analysis document called `analysis_markdown`, must open with a title line in this form:

```
NCT · acronym · asset (mechanism) · sponsor · phase · status
```

The line gives the trial's NCT id, its acronym, the asset with its mechanism in parentheses, the sponsor, the phase and the status, separated by middle dots. The whole document is capped at 2,500 words (the prompt writes "<= 2,500 words"), ten times the 250-word limit on the trial's card.